Devon, who owns a bicycle repair shop, sees a small bar beside one figure in his business report and triangles beside others. He wants to know what the bar means and how much each number really moved.

These marks come from the output template of the business-pulse skill in Anthropic's Small Business plugin. Its arrow convention has three symbols: ▲ for up, ▼ for down and ▬ for flat. Flat has a defined meaning, a change of less than 1%, so Devon's bar marks a figure that barely moved.

The template tells Claude always to show the delta, the size of the change, after the arrow, so the direction never appears without the amount. A space separates the two: `▲ USD 2k` is the correct form, and `▲USD 2k` is not.